Returning to Managed Agents work after an organization admin sign-in requires restoring a workspace login, because the `org:admin` login leaves `admin` active in the `ant` CLI. This applies to the beta `anthropics/anthropic` Terraform provider on the Claude API. The sequence is:

```bash
ant profile list   # note the profile marked *
ant auth login --profile admin --scope org:admin --base-url https://api.anthropic.com
ant profile activate <profile>
```

If the marked profile was `admin`, or nothing was marked, pick a different workspace login for the last step. A user with none creates one through `ant auth login --profile default`; otherwise `ant profile activate` is enough.